**We got a demand letter on Monday and a subpoena on Wednesday. Does the litigation-legal plugin in claude-for-legal handle things sent to us, or only letters we send out?**

It handles both directions, and inbound items have two triage skills of their own. For the letter, Anthropic's Litigation Counsel Plugin offers **demand-received**, which triages an inbound demand for merit, lays out options and cross-checks it against your portfolio of matters. For the subpoena, **subpoena-triage** classifies it, analyzes scope, burden and privilege, and produces an objections framework and a compliance plan. Each command takes a path:

```
/litigation-legal:demand-received [path]
/litigation-legal:subpoena-triage [path]
```

Both outputs are drafts for attorney review, not legal conclusions.